Developers who reach Claude through Microsoft Foundry, through Claude Models on Google Cloud in either the Anthropic managed or Google managed form, through Claude Platform on AWS, through Amazon Bedrock including bedrock-runtime, or directly through the Claude API can all have Claude reason before it replies. The feature is called thinking, and its status is stable on each of these platforms. It qualifies for zero data retention (ZDR), although Covered Models are subject to restrictions.